# Worked example: checking model routing on a Claude Code LLM gateway with PowerShell

Priya administers an LLM gateway that will forward Claude Code requests to her organization's model provider. Claude Code puts a model name such as `claude-sonnet-4-6` in each request, so the gateway must map every name developers use to an upstream model. In her product, as in most, the mapping is a routing table or model list in the gateway's own configuration.

Her gateway has no separate admin credential, so she issues herself a developer key and uses it as `<gateway-key>`. An administrative or test key that the gateway accepts would have worked too. With her gateway's URL in place of the example, she sends a minimal request:

```powershell
Invoke-RestMethod -Method Post -Uri "https://llm-gateway.example.com/v1/messages" `
  -Headers @{ "Authorization" = "Bearer <gateway-key>"; "anthropic-version" = "2023-06-01" } `
  -ContentType "application/json" `
  -Body '{"model": "claude-sonnet-4-6", "max_tokens": 1, "messages": [{"role": "user", "content": "."}]}'
```

**First attempt: a `404` that does not name the model.** Two things need checking in that case, the URL path and whether the gateway routes the name. Priya finds a typo in the path.

**Second attempt: an error that names the model.** Now she checks that the gateway routes that name and that the provider serves it. The name is missing from her routing table, so she adds it.

**Third attempt: `200` with a `content` field.** The gateway reached the provider. Since a prefix or catch-all rule can route a name to a different model, Priya opens the gateway's logs to confirm which model answered.

She then reruns the request for each remaining model name Claude Code will request, its background model included.